**Four mistaken beliefs about self-hosted workers, corrected**

Self-hosted workers in Claude Managed Agents are processes that you run yourself to claim queued work for sessions. Prebuilt versions exist in the `ant` CLI and in the Python, TypeScript and Go SDKs. The claims below sound plausible, and each one is wrong.

**"Tool calls run on my host, so the deployment is HIPAA eligible."**
It is not. Managed Agents is ineligible for HIPAA across all of its sub-features, so operating your own workers does not alter the status.

**"Self-hosting is enough to qualify for zero data retention."**
Managed Agents is not eligible for zero data retention (ZDR), and a single exception is stated: self-hosted Managed Agents under Legacy ZDR. Self-hosting meets only half of that description. Legacy ZDR is the other half.

**"The workers are a Claude API feature, so Claude Platform on AWS is out."**
Both platforms have them. The opposite error also occurs, in which one platform is assumed to be past the beta stage. Prebuilt self-hosted workers are in beta on the Claude API and in beta on Claude Platform on AWS.

**"The beta header is an optional extra."**
Beta headers are the way a developer gets at experimental features and new model capabilities before these become part of the standard API. For self-hosted Managed Agents workers, `managed-agents-2026-04-01` is a required header, whichever model the agent uses.

| Question | Answer |
| --- | --- |
| HIPAA eligible? | No, for any sub-feature |
| ZDR eligible? | No, except self-hosted under Legacy ZDR |
| Platforms | Claude API, Claude Platform on AWS (beta on both) |
| Beta header | `managed-agents-2026-04-01` |